Derek, a warehouse supervisor, insists to his admin that he never sent Claude a direct message. He typed his question in a panel inside Slack, and Claude still replied, "Your Claude account is connected, but it doesn't have access in this organization yet, usually because it needs a seat that includes Claude Code."

For Claude Tag, the Claude agent in Slack, two places count as direct messages (DMs) even though neither looks like one: the Claude app's **Messages** tab and Slack's assistant panel. The message means that the user's seat doesn't qualify for one-to-one DMs, so it can appear when someone believed they were using a channel. Derek gets his answer by opening a real channel and mentioning `@Claude` there, which doesn't depend on seat type. To use the panel or the **Messages** tab, he asks his Claude admin about his seat assignment.